**First-week tutorial: the `agents-config` repository**

Welcome to the team. This walkthrough explains how our Claude Platform configuration is stored and which tool applies it.

**Step 1: meet the tool.** We use the Anthropic CLI, which you run as `ant`. Every API resource shows up in it as a subcommand, so you can reach any resource from a shell.

**Step 2: understand why the repository exists.** We want reviews and history for our agents, environments, skills, memory stores, vaults and deployments. The recommended way to hold those as version-controlled files is `ant apply`, so we adopted it instead of writing our own scripts.

**Step 3: read the files.** Three properties of `ant apply` explain what you will see:

- The file layout is specific to the resource kind, so follow the layout for the kind you are adding, whether that is a skill or a vault.
- `ant apply` infers which kind a file describes.
- One file can point to another by path. Before you move or rename a file, search for paths that refer to it.

**Step 4: notice the lock file.** You will come across `claude-lock.json`. It belongs to `ant apply`.

**Step 5: learn the flags.** The full set is `--dry-run`, `--yes`, `--force`, `--prune`, `--upgrade` and `--lock-file`. A flag follows the command:

```bash
ant apply --dry-run
```

Look up what each flag does before adding it to a script.

**Step 6: look at the pipeline.** `ant apply` has a CI setup, and our pipeline follows it. Ask your mentor to walk through that job with you.